**Briefing: Workload Authorization Grant (WAG)**

**What was announced.** On December 8, 2026, Anthropic introduced support for Workload Authorization Grant, abbreviated WAG. It is an open standard, built on OAuth, through which agents reach tools and systems with a traceable identity and scoped access. Anthropic says the standard gives enterprises more control and visibility over their agents, which makes the agents easier to scale securely.

**Who wrote it.** WAG is proposed as an IETF draft. Engineers from five companies co-authored it: Anthropic, Defakto, Okta, OpenAI, and Ping Identity. Its foundation, OAuth, is the standard that most apps already use to grant access.

**Who can adopt it.** Because WAG is open, adoption is possible for any agent platform, MCP server or identity provider. Each plays a different part. Agent platforms issue the grants, MCP servers accept them, and identity providers sit between the agents and the MCP servers.

**Where it was available.** On the announcement date, two Anthropic agent platforms supported WAG, both in beta. Claude Tag offered a public beta. Claude Managed Agents offered a private beta for hosted and self-hosted deployments, and teams had to request access to it.

**Where builders start.** A developer of an MCP server has two options: accept WAGs from Claude Managed Agents, or use the protocol extension to add support for any agent platform. Anyone bringing WAG into an agent platform or another tool can read the specification and follow the standard's development on GitHub.